**Extending Claude Code: hooks, mods, skills and commands in 2.1.348**

People who build on Claude Code through hooks, mods, skills or commands met four changes in version 2.1.348. Two give extensions more to work with, and two affect runs started with `claude -p`.

The first concerns `UserPromptSubmit` hooks. Their input gained a field called `attachments`, which holds the images and documents that were sent along with the prompt. Every image comes with a file path, so a hook can tell both that an image was sent and where it is.

The second concerns mods and the `ui.offer` event. In 2.1.348 the event also fires before a prompt suggestion is generated, which gives a mod the chance to decline the suggestion. A mod that cares about toasts alone can narrow what it hears by matching on this:

```
place: "toast"
```

Skills and commands are touched by the third change. They may include shell lines that begin with `!`. In `claude -p` and in piped runs, a `!` line that uses piped arguments is now left for Claude to run, unless the arguments are just one plain word. The advice in Anthropic's changelog is to pass trusted arguments in the prompt instead.

Last, failures of managed hooks became visible. If `claude -p` carries on after a managed hook couldn't run, timed out or returned invalid JSON, it writes a warning to stderr. Windows shows that warning only with text output in a terminal.